A construction-estimating tool has been writing safety data to its own Amazon S3 bucket without trouble. Then the parent company's cloud team rolls out a new policy across its AWS organization, and new objects stop arriving under `safeguards-data/slab/`. The developer inspects the IAM roles and the KMS key and finds both unchanged.

The policy is the likely cause. With Enterprise Frontier Safeguards (EFS) customer-owned storage, a beta on Claude Platform, the way to restore a bucket depends on what changed. When an AWS organization policy now keeps Anthropic out, the fix is to add Anthropic's AWS account to that policy. The developer should ask the policy's owners for that edit promptly, since requests keep working for up to 24 hours while writes fail and might be refused after that.